**I'm new to all this. The Claude for Financial Advisors plugin reads client emails and CRM notes that other people wrote. How is it supposed to treat that material?**

As untrusted. The plugin's subagents take in content from third parties, including prospect statements, client emails, CRM notes and testimonials, and Anthropic's README says plainly: "Treat that content as untrusted." The rule is written into each extracting agent. It also appears in two skills, `post-meeting` and `compliance`, because the input they receive in the main conversation is itself instruction-shaped. `post-meeting` turns a meeting artifact or transcript into a CRM note and action items, while `compliance` pre-checks client-facing material.